Some integration problems do not call for sysVI, the system-level extension of scVI. Samples that share one technology are an example, and `batch_correction_sysvi.md` in the bio-research plugin's scvi-tools skill assigns them to standard scVI. A mix of 10x v2 and 10x v3 data gets the qualified entry "scVI (usually)". Where sequencing depth differs between datasets, the listed model is scVI with covariates.